The `.type` property is exposed by all `APIStatusError` subclasses in the Claude SDKs. `APIStatusError` is the class covering non-2xx HTTP responses from the Claude API, and `.type` returns the API error type string for the failure, such as `"rate_limit_error"`. With it, code can classify an error by type name instead of by HTTP status code. In the Python SDK, a caught exception `e` provides it as `e.type`.